The office manager of a small architecture studio keeps seeing new Claude products arrive before they are declared finished. She wonders why Anthropic lets the public in early, and whether her remarks on rough edges are wanted or would be noise.

What she is seeing is open beta, a launch in which people can use a product while it is still being refined. Anthropic gives three reasons for launching new products this way: it allows the company to experiment, to iterate, and to hear feedback from users. Hearing from people like her is therefore one of the stated purposes of an open beta launch.

Anthropic raises open beta in the context of user safety, where it expects new ways of interacting with Claude to bring new types of potential harm. If her comments concern safety measures, Anthropic encourages her to send them by email.